**Q: I've always assumed you need a mouse to start a selection or open a link in Claude Code's conversation view. Is that still true?**

Not on Claude Code v2.1.348 or later with fullscreen rendering enabled. At an empty prompt with nothing selected, press Shift+Left. That key runs `selection:extendLeft`, which in this situation shows a cursor in the conversation. The arrow keys move the cursor, and Shift+arrow keys select text.

To follow a link, move the cursor onto it and press Ctrl+], which runs `selection:openLink` and opens the link under that cursor. The cursor and `selection:openLink` each require v2.1.348 or later. Both actions are part of the `Scroll` keybinding context, which handles conversation scrolling and text selection in fullscreen mode.